**Q: We have a handful of Claude skills that only our marketing people would ever use. The admin upload seems to hand them to the entire org, which feels messy. Is there a tidier way?**

Yes, if you're on an Enterprise plan. Provisioning through **Organization settings > Plugins & skills** gives a skill to everyone, so team-specific skills are better bundled into a plugin, with that plugin assigned to the team's group. Members of the marketing group then see those skills, and people outside it don't.

Skills scoped this way show up in chat (on the web and in the "Chat" tab of Claude Desktop), in Claude Cowork, and in Claude Code in the terminal for users who sign in with their Claude account.